Up to 30 seconds can pass at startup before Claude Code v2.1.259 or later connects MCP servers, because it is waiting for its server-managed settings fetch to confirm a cached list of organization-provided servers. After a failure or timeout, the session opens without those servers, `/status` says they are missing, and they connect when a subsequent fetch succeeds in confirming them. The cached block that triggers this wait is `managedMcpServers`.